**Q: Why does Claude say "Group DMs aren't supported yet. Try a channel or a 1:1 DM instead." in one of my Slack group chats? There's a partner from another firm in it, if that matters.**

It likely does matter. Claude Tag posts that reply when it can't answer in that group DM, and there are two usual causes. One is that the group DM includes someone from another company through Slack Connect, which matches your situation. The other is that your company uses Slack Enterprise Grid and the people in the group DM share no workspace. In either case, ask Claude in a channel or in a one-to-one DM instead.